**Q: I assumed turning on streaming would make my Claude agent finish its tasks faster. Is that why everyone recommends it?**

In the Claude Cookbook's latency optimization guide (November 2, 2026), streaming stayed on for a different reason. Streaming the reply and showing UI while the model thinks got something on screen sooner without changing task time. They shorten the wait that a user perceives. The limit on long waits came from three other controls: a turn cap on model calls, a last-call message sent just before that cap, and a timeout. Together these bound the worst case at almost no cost. In the guide's sweep across Opus 5.5, Sonnet 5.5 and Haiku 5.5, a 60-second timeout wouldn't have ended any of 15,172 task runs.